An existing commerce agent may parse UI components out of text, send a user id with the request, and rebuild state for every request. The reference in anthropics/commerce-agents changes each of these. Components come from one tool apiece, filled on the server, with a single `ui` event each. The principal is bound when the session starts, and state is saved along with that session. The UI code is `commerce_common/presentation.py` plus the shopping or merchant role's `enrichment.py` and `tools/presentation.py` (commerce-ui-tools skill); the session code is `examples/demo_common/sessions.py`.